**How self-hosted Claude Managed Agents is laid out on Kubernetes**

Self-hosted Claude Managed Agents is gated. An organization asks its Anthropic account team for access, and that request also covers the download of the release archive. The archive holds two Helm charts that together run the stack on a Kubernetes cluster. After you extract it, you run every install command from its top directory.

The first chart, `cma-server`, is the server half. It applies the database schema and starts two servers behind a Service, all in a namespace that is also called `cma-server`.

The second chart, `cma-sandboxes`, is the execution half, and it lives in the namespace `cma`. It runs a dispatcher along with the sandbox pods. The dispatcher polls the server for work, and each session receives a sandbox pod of its own. Inside that pod, a worker carries out the agent's shell and file tools.

PostgreSQL belongs to neither chart. You supply the database yourself, outside both of them.

The cluster must run Kubernetes 1.30 or later and offer three things, each with a Google Kubernetes Engine (GKE) equivalent:

| Requirement | On GKE |
|---|---|
| Agent Sandbox controller | Agent Sandbox add-on |
| Nodes that run gVisor | GKE Sandbox node pool |
| Network plugin that enforces NetworkPolicy | Dataplane V2 or Calico |

GKE is not the only choice. On another kind of cluster you follow the same steps, although the cluster prerequisites and a few chart values change.